`"cache_control": {"type": "ephemeral"}` marks a prompt caching breakpoint, and for Claude's computer use toolset definition it is entry only: it goes on the `computer_toolset_20260801` object itself.

```json
{
  "type": "computer_toolset_20260801",
  "cache_control": { "type": "ephemeral" }
}
```

Breakpoints placed later in the conversation follow a separate rule. Claude often sends several computer actions in one turn, called a batch, and a breakpoint on any `tool_use` or `tool_result` block within a batch takes effect at the end of that batch.